**Q: I'm building a small admin page in Go that shows all of our Bedrock agents, and clicking one should show its versions. Will I need two different row types for those two tables?**

One row type covers both. In the Anthropic Go SDK's beta Bedrock namespace, `client.Beta.Bedrock.Agents.List` sends GET /v1/agents to list agents, and `client.Beta.Bedrock.Agents.Versions.List` sends GET /v1/agents/{agent_id}/versions to list one agent's versions. The two calls return the same paginated type, `*pagination.PageCursor[anthropic.BetaManagedAgentsBedrockAgentListItem]`, together with an `error`.

The inputs differ: the versions call needs an agent ID and has its own params type.

```go
// listParams is an anthropic.BetaBedrockAgentListParams
agents, err := client.Beta.Bedrock.Agents.List(ctx, listParams)

// versionParams is an anthropic.BetaBedrockAgentVersionListParams
versions, err := client.Beta.Bedrock.Agents.Versions.List(ctx, agentID, versionParams)
```